Right after inviting a colleague through the Admin API, a developer of a crossword-hint app starts her local test server in the same terminal. The server complains that `ANTHROPIC_API_KEY` is missing, yet it starts normally in a neighboring tab.

The admin sign-in explains the difference. Its steps include `unset ANTHROPIC_API_KEY` and an `export` of the `org:admin` access token into `ANTHROPIC_AUTH_TOKEN`. Both commands changed environment variables only in the shell where she typed them.

There are two ways to undo them. She can close that shell. Or, to keep working in it, she removes the token:

```bash
unset ANTHROPIC_AUTH_TOKEN
```

and then sets `ANTHROPIC_API_KEY` again, because her server uses it.

The `ant` CLI's active profile is a separate cleanup. The sign-in made `admin` active for her other shells as well, so she switches back, for example with `ant profile activate default`.